The 2026 FTI Consulting / Relativity General Counsel Report found that 87% of general counsel reported generative AI use within their teams. The prior year, the share was 44%, so the reported figure nearly doubled from one year to the next. Anthropic cites this finding in the foreword of its guide "Claude for the legal industry."